A freelance developer has a Windows desktop tool that signs in to Zoom on her own laptop, and she wants to know which habits to add before handing it to a client. The authentication guide for the Zoom Windows Meeting SDK, part of the partner-built Zoom plugin for Claude in anthropics/knowledge-work-plugins, lists three best practices for authenticating with a JWT (JSON Web Token).

First, validate the JWT before using it, so a malformed token is caught in her own code. Second, wait for authentication with a timeout and progress updates, so the app reports that it is still waiting and eventually gives up instead of hanging. Third, clean up the SDK on failure and on success as well. The guide illustrates each practice with a C++ function: `ValidateJWT`, `WaitForAuthenticationWithProgress` and `Cleanup`.